Newly moved in-house from a firm, Daniel spends an afternoon polishing the wording of a notice asking staff to keep their documents, and wonders whether wording is really where the danger lies.

The `legal-hold` skill in the `litigation-legal` plugin of Anthropic's anthropics/claude-for-legal repository takes the view that it is not. It calls a legal hold "the most mechanical high-stakes document in-house counsel writes." In its account the notice itself is templated, and the ways a hold fails are operational: it is issued too late, scoped too narrowly, never refreshed, or never released.

For that reason the skill covers the whole life of a hold, in four phases: issue, refresh, (release) and track. They correspond to the flags `--issue`, `--refresh`, `--release` and `--status` on the `/legal-hold` command. Daniel's attention is better spent on timing, scope and follow-through than on sentences.